`len(toolResults) == 0` is the exit condition of a tool-calling loop written with the Anthropic Go SDK. Until it holds, every iteration passes both `Messages` and `Tools` to `client.Messages.New`, gathers the tool results for that Claude API response, and returns them all together in one user message. The `messages` and `tools` slices are set up before the loop.

```go
for {
	message, err := client.Messages.New(context.TODO(), anthropic.MessageNewParams{
		Model:     anthropic.ModelClaudeOpus5_6,
		MaxTokens: 1024,
		Messages:  messages,
		Tools:     tools,
	})
	if err != nil {
		panic(err)
	}

	messages = append(messages, message.ToParam())
	toolResults := []anthropic.ContentBlockParamUnion{}

	// run each requested tool and append its result to toolResults

	if len(toolResults) == 0 {
		break
	}
	messages = append(messages, anthropic.NewUserMessage(toolResults...))
}
```